An engineer writing a log-triage assistant wants Claude to pace itself while it digs through an incident and to report progress before tokens run out. She knows the field that sets the allowance and wants to know what else the request has to carry.

The feature is task budgets, an advisory token allowance for a full agentic loop, in beta on the Messages API for select models. Using it requires the beta header `task-budgets-2026-03-13`. In the Python SDK, she passes that value in the `betas` list on `client.beta.messages.stream`, here with Claude Opus 5.6:

```python
client = anthropic.Anthropic()

with client.beta.messages.stream(
    model="claude-opus-5-6",
    max_tokens=128000,
    output_config={"task_budget": {"type": "tokens", "total": 64000}},
    messages=[{"role": "user", "content": "Find the cause of last night's outage."}],
    betas=["task-budgets-2026-03-13"],
) as stream:
    response = stream.get_final_message()
```

The `task_budget` object sets the allowance, and the `betas` entry supplies the required header.